An inline SVG carries the Claude logo in Anthropic's samples for the sign-in button and the Linked billing button of Claude Platform OAuth (beta). It comes before the button's words. Its attributes include `viewBox="0 0 24 24"`, `width="20"`, `height="20"`, and `aria-hidden="true"`, and its path has the fill `#D97757`.

```html
<svg xmlns="http://www.w3.org/2000/svg" viewBox="0 0 24 24" width="20" height="20" aria-hidden="true">
  <path fill="#D97757" d="..."/>
</svg>
```

The `d` value is shortened here; the full path data is identical in both samples.